At a large logistics company, an IT lead named Marcus receives a steady stream of requests from one engineering channel in Slack: switch Claude's model, hook up another repository, add a connection. He wants that team's tech lead to handle these for her own channel.

On the Enterprise plan, Claude Tag supports this with channel managers, people named for a particular channel. A channel manager sets the channel's default model, repositories, connections, and plugins from the channel's Configure page on claude.ai.

Two kinds of people can name a channel manager. An Owner can, and so can a Claude Tag admin whose role also sets **Identity & Access** to **Can manage**. If Marcus is a Claude Tag admin without that setting, he needs an Owner to name the tech lead, or another Claude Tag admin whose role includes it.